**I don't have real user questions yet. Any quick way to see whether Claude grasps how to use the knowledge base I put in its prompt?**

Have Claude generate the questions itself. After the knowledge base entries and your required response format, add a request like this one:

```text
Write some test questions for yourself and answer them using the knowledge base, just to make sure you understand how to use the knowledge base properly.
```

Anthropic's IT support example uses that wording. Its sample reply poses two scenarios, a forgotten email password and reaching internal resources from home, and answers each in the required `<response>` format with `<kb_entry>` and `<answer>` fields. Reading such output lets you check whether Claude picked the right entry and kept to your format.